Limits can apply on both sides of an offering built on Claude: the instructions that go in and the output that comes out. Consider a product in which a customer simply makes a purchase and sees either "Approved" or "declined". That is the typical fraud check, and Claude Platform places it in the non-promptable class, not the promptable one, citing limited instructions together with limited output.